**Q: In Managed Agents, can one session run at a different effort than the agent it comes from? And if nobody sets it, it matches the Messages API default, right?**

Effort, the control for how many tokens Claude spends when responding, can be set in two places in Managed Agents: as `effort` on the agent's model object, or in a session's model override. The override is the place for a value tied to one session.

The second assumption isn't safe. When no value is set, Managed Agents applies a default level, and for some models that default differs from the Messages API default. If you need a particular level, set `effort` explicitly. The field location differs too: the Messages API uses `output_config.effort` on each request.